Identity administrator Hamid is asked to let Claude Desktop sign employees in before fetching their settings. Out of habit he starts creating a web application with a secret, and wonders whether the registration he made for the gateway's single sign-on could serve.

It can. For a bootstrap server (the endpoint returning each user's Claude Desktop configuration) in separate identity provider (PKCE) mode, the registration is a native or public application with a loopback redirect URI and no client secret. It is identical to the one for gateway single sign-on, so Hamid reuses that. On Microsoft Entra ID he also sets an **Application ID URI**: App registration → **Expose an API** → **Set**, accepting the default `api://CLIENT_ID`. The `CLIENT_ID/.default` scope does not resolve without it.